A procurement officer at a college has a scoring sheet that ranks AI vendors only on how well their models perform, and she suspects it misses something. Syracuse University's choice, as Anthropic's case study describes it, rested on more. Syracuse evaluated multiple AI providers for more than a year before choosing Claude, and model quality was only part of the decision. Chief Digital Officer Jeff Rubin named two other considerations. The first was fit with the institution: he said the ethical side, the safety and the values aligned with what the university wants to do within higher education. The second was the working relationship. According to Rubin, Anthropic looked at Syracuse from the beginning "as a partner, not a standard vendor relationship."